**A teammate's export is full of `academy_enrollment` objects. Is each one a person or a course?**

*New here, and I inherited a file of JSON pulled from Anthropic's Admin API.*

Neither on its own: each object is the pairing of the two. Claude Academy, at academy.claude.com, is Anthropic's site of courses on using Claude, and an enrollment is one member's record in one course there. A colleague who took three courses therefore accounts for three enrollments, and a course taken by forty members accounts for forty. The object marks itself with `"type": "academy_enrollment"`.

The Admin API lists these records for Claude Enterprise organizations (not those with HIPAA readiness enabled), so that their own systems can show who took which course and who completed it.